An early customer eager to connect their Claude organization on the day a product's OAuth app is created may be unable to. Under Linked billing, a beta feature of Claude Platform, a fresh app isn't live until it has been published, and before then it sits in testing. The only people able to link it during that period are those the app names on its **Test users** list.